Checking every amendment and waiver request against the original terms is part of covenant and borrower monitoring across the book, which Anthropic names as the process distinctive to private credit firms. A firm of this kind that is new to Claude is advised to begin with the credit memo, the credit model and financial spreading. These recommendations are found in Anthropic's guide "The AI Investment Firm."